# Design note: what `mount_as` does and does not protect

**Context.** Our agent runs in Claude Managed Agents on Amazon Bedrock. It reads a style library and writes drafts, both held in S3 and attached as `s3_mount` resources in the beta Create Session request (`POST /anthropic/v1/sessions`). Each entry carries `type: "s3_mount"`, `mount_as`, `mount_path`, `region` (the bucket's AWS Region) and `s3_uri`; `description`, `instructions` and `is_output` are optional.

```json
{
  "type": "s3_mount",
  "mount_as": "read_only",
  "mount_path": "/mnt/style-library",
  "region": "us-east-1",
  "s3_uri": "s3://acme-content/style/"
}
```

**Observation.** `mount_as` must always be stated, as `"read_only"` or `"read_write"`, so nothing becomes writable by omission. It fixes only the mode at sandbox start. Code running in the sandbox may be able to remount the folder the other way, and it can reach S3 directly as the execution role of the sandbox that `environment_id` names.

**Two roles.** The role in `execution_identity` is the one the session runs as. S3 resources depend on the other one, the sandbox's execution role.

**Decisions.**

1. The sandbox's execution role gets no write access to `style/`. That permission, not `"read_only"`, keeps the library unchanged.
2. The same role gets list and read access to both folders, which either mode requires. A write-only grant on the drafts folder could mount while the folder is empty and then fail at every start with `s3_access_denied_error` once a draft exists. Any `s3_object` we add later needs read access for this role as well.
3. The drafts folder is mounted `read_write`. Tools can create, replace and delete files in it, but appending and renaming are not possible. Because an in-place save fails and may leave an empty file, tools assemble each draft in another location and copy the finished file in.